**If I call `CompactBeforeNextTurn()` while Claude has tool calls outstanding, does it cut them off and summarize right away?**

It doesn't. In the Anthropic Go SDK's tool runner, with the `compact-2026-09-04` beta passed in `Betas`, the method merely schedules a compaction. The runner first lets the current turn finish, tool calls included. A turn that was paused with the stop reason `pause_turn` is resumed and completed before anything else happens. After that, the runner asks for a summary, swaps its message history for the compaction response that the API returns, and continues the loop.

Calls don't stack up either. When you call `CompactBeforeNextTurn()` a second time before the scheduled compaction has run, the new one replaces the pending one.